**Decision guide: where to refine a video edited with HyperFrames by HeyGen**

HyperFrames by HeyGen, a connector in the Claude marketplace, lets a person edit videos with Claude and build motion effects, hooks and captions. Once edits exist and the person has viewed them, HeyGen's listing offers two ways to carry on. The choice depends on how the person wants the next change to be made.

**Option 1: stay with Claude.** This route fits someone who wants to keep iterating on the edits through Claude. For example, a person who has viewed an edit and wants a different hook can continue the work there. The connector provides these tools for Claude:

```
video_edits_open_panel
video_edits_wait
video_edits_apply
video_edits_list
video_comments_read
video_share_page
compose
get_project_status
video_edits_auto
```

**Option 2: open HyperFrames' studio.** This route fits someone who wants to make adjustments by hand. In the studio, the user fine-tunes two things manually: the elements of the video and its timeline. A person who prefers to adjust a particular element personally would open the studio for that.

**The deciding question.** Is the next step another round of edits through Claude, or a manual adjustment? Another round points to Claude. A manual adjustment to an element or to the timeline points to HyperFrames' studio. HeyGen presents both as available ways to continue after viewing the edits.